A newline or a non-ASCII character changes how a Model Context Protocol (MCP) client mirrors a tool argument into an HTTP header over Streamable HTTP, while ordinary ASCII passes through untouched.

| Argument | Reason | Header |
| - | - | - |
| `"line1\nline2"` | Newline | `Mcp-Param-Text: =?base64?bGluZTEKbGluZTI=?=` |
| `"Hello, 世界"` | Non-ASCII | `Mcp-Param-Greeting: =?base64?SGVsbG8sIOS4lueVjA==?=` |
| `"us-west1"` | Plain ASCII | `Mcp-Param-Region: us-west1` |

The `=?base64?` prefix and `?=` suffix enclose Base64 of the value's UTF-8 form. These three cases are among the value encoding examples in SEP-2243, created 2026-02-04 and kept as a Final record of the accepted design.